**Q: Ad platform says 60 conversions, CRM says 41 leads. Something's broken?**

Not necessarily. The gotchas file for the growth-pulse skill, part of Anthropic's small-business plugin, says this kind of disagreement is normal, because the ad platform and the CRM use different attribution windows and different definitions. Picking whichever number is flattering misleads.

Claude is told to report both numbers, name the gap, and say which one it used and why. The skill's good example uses those same figures:

```
The ad platform reports 60 conversions; the CRM received 41 leads with it as the source.
The 19-lead gap is normal attribution difference. Using the CRM number, since
that's what your team actually worked.
```